**Role-based model access in Claude Enterprise**

Role-based model access sets which models, and how much effort, a Claude Enterprise member's custom roles allow. Disabled models don't appear in the member's model picker, and the effort menu stops at the role's cap. In the Claude Code CLI, trying to switch to a disabled model returns an error:

```
/model <disabled-model>
```

Admins who configured model access use these three behaviors to verify it.